The math-proof plugin, Anthropic's pair of Claude Code skills for research-level mathematics, is installed from the `claude-plugins-official` marketplace with one command:

```
/plugin install math-proof@claude-plugins-official
```

It needs Claude Code 2.1.280 or later. The multi-agent `siege` skill also needs Python 3.7 or later, available on the PATH as `python3` or `python`. No extra Python packages are required.